**The polling loop for a Message Batch (Python SDK)**

A polling loop repeatedly retrieves a Message Batch from the Claude Message Batches API and exits once processing is over. Each pass calls `client.messages.batches.retrieve`, compares `processing_status` with `"ended"`, and pauses before the next pass if the batch is still running. The example below sleeps 60 seconds between checks.

```python
import time
import anthropic

client = anthropic.Anthropic()
MESSAGE_BATCH_ID = "msgbatch_01HkcTjaV5uDC8jWR4ZsDV8d"

while True:
    message_batch = client.messages.batches.retrieve(MESSAGE_BATCH_ID)
    if message_batch.processing_status == "ended":
        break
    time.sleep(60)
print(message_batch)
```